**Q: I keep several projects in Claude, and they feel like separate islands. Is there any way for one of them to talk to the others?**

There is, in beta. The Claude changelog announces the feature under the heading "Projects can now message each other": you can let one of your Claude projects message your other projects. As the changelog words it, this is something you allow, and the projects on the receiving end are your own.

Availability depends on your plan. The changelog lists project-to-project messaging as a beta on three plans: Pro, Max, and Ultra. If you subscribe to one of those, you can let a project send messages to the other projects you have in Claude.